**Q: How do I sequence a multi-step interactive slash command so it doesn't feel like a random questionnaire?**

Anthropic's plugin-dev plugin addresses this in its command-development skill, which lists five flow-design practices for Claude Code commands that gather input with the AskUserQuestion tool. Put questions in a logical order so that they flow naturally. Let later questions use earlier answers. Ask only what is needed, and group related questions together. Show progress by indicating where the user is in the flow.

The skill's example from the multi-agent-swarm plugin illustrates building on earlier answers: the agent count chosen in the first question sets how many times its Guided task-creation loop runs.